**Q: Honest beginner question. If Claude clicks a button during computer use, doesn't it already know what that button does? Why look at the screen again afterward?**

Claude can't be sure what a click will do. From its perspective, pressing a button might navigate to a new page, open a menu or set off any number of other changes. Unless it sees the result, Claude has no way to tell whether the action succeeded, and no way to know what state the environment is now in. The screenshot that Claude receives after each computer use action answers both questions: it shows whether the click had the intended effect and what the interface looks like now.